**Q: Formula for merging ranked search results by rank? And is a high score good or bad?**

Reciprocal rank fusion (RRF), as taught in Claude Academy's Building with the Claude API course for merging vector and BM25 search results, uses this formula:

```
RRF_score(d) = Σ(1 / (k + rank_i(d)))
```

Here `d` is a document or text chunk, `k` is a constant, and `rank_i(d)` is the rank of `d` in the i-th ranking. You compute one term per ranking and add the terms up. With two indexes, a chunk ranked first in one and second in the other scores 1/(k+1) + 1/(k+2).

High is good. A higher RRF score means a more relevant text chunk, so the merged list is sorted with the highest score first.